An allow rule does not always let Claude Code update an artifact without asking. Visibility decides it: if the artifact can be seen by people outside the user's organization, or if Claude has no way to check who can see it, a request for confirmation comes before the update. This ask-first behavior for artifact updates was added on November 12, 2026, in Claude Code 2.1.323.